The pia-generation skill in Anthropic's claude-for-legal privacy-legal plugin lists five "strong indicators" that a Privacy Impact Assessment (PIA) is worth doing even when no statute strictly requires one. They are new technology or novel use of existing technology, children's data, combining datasets that weren't collected together, data that could enable discrimination, and processing that users wouldn't expect. Claude is also told to research whether any of the five independently triggers a mandatory assessment under the applicable regime.